**Downstream service expects an object with `title`, `author` and `year`. Claude API gives me a friendly sentence containing them. Fix?**

Use tool use. A tool schema enforces the shape of the output, so you get a JSON object with specific fields instead of prose that happens to include the information somewhere.

Define a tool whose schema lists the three fields your service needs and pass it in the request's `tools` array. When Claude calls it, the response carries a `tool_use` block containing the tool name and a JSON object of arguments, and those arguments are the structured record you hand to your service. Structured, guaranteed-shape output is one of the core reasons to use tools on the Claude API, alongside performing actions and fetching external data.